**Q: Ran `cargo run` on the Rust MCP client. Got a usage line, then it quit. What's missing?**

The command that starts your server is missing. In the Rust version of the Model Context Protocol (MCP) "Build an MCP client" tutorial, `main` drops the program name and treats all remaining command-line arguments as the MCP server command. With none supplied, it prints the usage message and exits with status 1:

```rust
if server_args.is_empty() {
    eprintln!("Usage: cargo run -- <server_script_or_binary> [args...]");
    std::process::exit(1);
}
```

Put `--` after `cargo run`, followed by whatever you would normally type to start the server:

```bash
cargo run -- python path/to/server.py
cargo run -- node path/to/build/index.js
cargo run -- path/to/server-binary
```

These three lines cover a Python server, a Node.js server and an executable server.